Reports from the Usage and Cost Analytics API are organization-wide: Claude Code and Console use count in them along with API traffic. An API key that several projects share mixes those projects together, so no read can be attributed to one of them, and that includes a read meant to confirm savings after a change ships. An auditor should compare the measured footprint with the code under review, looking for the same models and a believable order of magnitude.